A technical writer who also codes has added a public class to the Computer Use Demo, with one tiny helper method and one complicated method. She is unsure how much explanation each needs and whether anything outside the code must change.

The documentation guidelines in the demo's CONTRIBUTING.md, in anthropics/claude-quickstarts, ask for docstrings on all public classes and methods, so the class and both methods get one. Length depends on complexity. A simple function gets a concise, single-line docstring, which suits the helper. A complex function gets a brief description, its args or parameters if they are not obvious, its return value if that is not obvious, and any important notes about behavior.

Outside the code, contributors are asked to keep README.md up to date and to document new features and changes in clear, concise language. The writer therefore checks README.md against what she added.